Skill 7, "Problem Inversion Strategies" ("Turn It On Its Head"), is a reference file named `07-problem-inversion.md`. It belongs to the scientific-problem-selection skill of the Bio-Research plugin, which lives in Anthropic's knowledge-work-plugins repository on GitHub. The file addresses researchers who are stuck on an obstacle. Its advice is to reframe or invert the problem instead of pushing harder on the approach that is currently failing to move forward.